# How to turn on Claude Tag in a Slack Connect channel

Claude Tag is silent by default in Slack Connect channels, the channels a Slack workspace shares with another company. The setting **How should Claude work in channels with guests** starts at **Restrict**, and under that value a mention gets neither an answer nor a notice. **Channel only** or **Full access** makes Claude answer. An Owner or a Claude Tag admin can change the value.

1. **Review the channel first.** Its instructions, its notes, and the connectors and repositories Claude has there should be treated as available to the other company. Open the channel's page under **Claude's access > Channels**, check its bundles (the attached sets of connectors, repositories and instructions), and remove the channel from any bundle you don't want used there. Check the channel's memory files too.
2. **Pick a scope.** Under **Claude's access > Channels**, open the **Slack** page, a workspace's page, or one channel's page.
3. **Set the value.** On the **Advanced** tab, set **How should Claude work in channels with guests** to **Channel only**.

One value serves both kinds of channel. It also applies to the scope's channels that include guests, and a scope already on **Channel only** or **Full access** for guests answers in its Slack Connect channels with no further change.

One case needs a channel-level fix. If the channel has no value of its own and Claude is added by someone who isn't a full member of your workspace, Claude sets that channel's page to **Restrict**. This covers someone from the other company, a guest, a bot or workflow, and an auto-join pattern. Open that channel's page and choose **Channel only** on its **Advanced** tab.